Deciding whether a faster Claude API application is worth extra money requires seeing how much speed is available without the added spend. A result that relies on higher cost is therefore shown next to the result from only those changes that add no dollars. Every outcome states the wait in seconds along with quality and cost. This combined reporting is one of the six ground rules of `/claude-api latency-optimize` in the claude-api skill.